**Omitting the connection name in `mcpdo` scripts**

A command in the experimental MCP Inspector client `mcpdo` can pick its MCP server connection with the `@name` shorthand or the `--connection` flag, as in `mcpdo @my-server tools/list`. A script whose stdin is not a TTY may want to leave both out and fall back to whichever connection was used last. Setting one environment variable to `1` allows that fallback without a TTY on stdin, and the variable is `MCP_ALLOW_DEFAULT_CONNECTION`.